**Null `speed` on a fallback entry: C#, Go, Java and Rust SDKs**

The `speed` field of a fallback entry (the model that takes over a refused Claude API request) accepts `null`. These four SDKs express it as follows.

C#:
```csharp
new BetaFallbackParam(model) { Speed = null }
```
Go:
```go
ExtraFields: map[string]any{"speed": nil}
```
Java:
```java
.speed(Optional.empty())
```
Rust:
```rust
Nullable::Null
```

For server-side fallback, the null selects standard speed under the `server-side-fallback-2026-07-01` beta, while `server-side-fallback-2026-06-01` treats it as not set.